**We already run an internal CA and would rather issue the proxy's cert ourselves. Is that allowed with a Claude Enterprise MCP tunnel, or is Anthropic's setup tool the only option?**

You can use your own certificates. Doing so also means the `setup` component doesn't use the tunnel certificate API, the beta API it otherwise relies on.

Your certificates must still follow the tunnel's certificate requirements, which set rules for both the certificate authority (CA) and the server certificate. The server certificate belongs to `mcp-proxy`, the proxy in your network, and TLS encrypts each request from Anthropic as far as that proxy. In the typical install, by contrast, `setup` creates the CA and the certificate and renews the certificate on scheduled runs. Either way, track when your certificates and tokens expire.